An Azure subscription with no Claude deployment isn't ready to be linked in the Verification Portal, the Anthropic site that connects cloud accounts to your organization. The deployment must exist beforehand and must be in that same subscription. To meet the requirement, deploy a Claude model there in Microsoft Foundry, then start the link.